**Q: What is the "credit token" in Claude's client-side fallback, and why does it matter for my streaming endpoint?**

It is what the middleware needs in order to carry on mid-stream. Client-side fallback is a beta SDK middleware that retries a refused request on the models in your list. When the response is streamed, it can continue on a fallback model only if it has a credit token, and some refusals come without one.

The practical result is that your stream can finish in a refusal while unused fallback models remain in the list. You have two ways to deal with it: send the request again without streaming, or handle the refusal in your own code. The cases in which this happens differ from one SDK to another, so do not assume that another language behaves like yours.